**Is summarizing in the background safe to treat as a stable, works-everywhere Claude feature? I want to make it the default in our SDK wrapper.**

A blanket default would overreach. Background compaction, also called async compaction, lets a conversation continue on its full history while a separate request writes a summary that you swap in later. It belongs to the Messages API, and its status is beta on every platform that offers it. It also works only on select models, and the selection changes with the platform. The Claude API lists 18 models, the longest list, while Microsoft Foundry (hosted on Azure) lists 7, the shortest. Have your wrapper decide by the combination of platform and model, because a model name alone doesn't settle whether the feature is supported.